To obtain the Linux edition of Zoom's Meeting SDK, go to the Zoom Marketplace (marketplace.zoom.us), as the quick start in the Linux guide of the Zoom plugin for Claude directs. The download is a tar archive and has to be extracted before the project structure is set up. Its file name follows the pattern `zoom-meeting-sdk-linux_x86_64-{version}.tar`, where the version placeholder is replaced by the actual version.